After moving saved conversations into a new database table, Mei-Ling saw her tutoring app fail whenever it resumed after a tool call. One column was cutting long strings short, and the damaged value was a long code attached to Claude's reasoning.

That code is the `signature` of a thinking block. With extended thinking on Claude Sonnet 5.5, each thinking block carries a cryptographic signature over the full, unsummarized reasoning, and the Claude API requires the block back byte-for-byte, signature included. A Claude Cookbook test in Python altered only the last four characters:

```python
block_dict = block.model_dump()
block_dict["signature"] = block_dict["signature"][:-4] + "AAAA"
```

Replaying that block produced a 400 `invalid_request_error`:

```
messages.1.content.0: Invalid `signature` in `thinking` block
```

Mei-Ling's fix is to store each block in full, so that the replayed assistant turn matches what Claude Sonnet 5.5 returned.